A language-tutoring app occasionally needs a one-off nudge, such as answering a single question in English, after which lessons return to Spanish. The developer currently deletes the nudge from the history on the next request to avoid paying for it again.

A turn-scoped system message in the Messages API does this job. It is a `role: "system"` message that reaches the model for one turn and afterward remains in the conversation history without costing tokens. Nothing has to be removed.

```json
{
  "role": "system",
  "clear_at": "next_user_message",
  "content": "The learner is confused: answer this question in English."
}
```

The app appends it after the learner's turn. The feature is in beta, needs the `mid-conversation-system-clear-at-2026-08-21` beta header, and is available on the models and platforms that support mid-conversation system messages, including Claude Opus 5.6.